**How to look up, sign out or remove a Claude Enterprise member with the Admin API**

*1. Get a suitable key.* User management calls for a Claude Enterprise (claude.ai) organization need an Enterprise Admin API key carrying the right scope, a named permission on the key. Reading members takes `read:members`. Any member `POST` or `DELETE` takes `write:members`.

*2. Find the member.* `GET /v1/organizations/users` lists members and can also look one up by email address. With `ANTHROPIC_API_KEY` set to the Admin API key, the Python SDK sends the key and version header for you:

```python
client = anthropic.Anthropic()

users = client.organization.users.list(limit=20)

for user in users:
    print(f"{user.id}: {user.email} ({user.role})")
```

*3. Read the record.* In cURL you supply both headers yourself: the key in `x-api-key`, plus `anthropic-version`. Here `ANTHROPIC_VERSION` holds the API version you use.

```bash
curl "https://api.anthropic.com/v1/organizations/users/user_01AbCdEfGhIjKlMnOpQrSt" \
  -H "x-api-key: $ANTHROPIC_API_KEY" \
  -H "anthropic-version: $ANTHROPIC_VERSION"
```

*4. Pick the action.*

- To change the role, send `POST /v1/organizations/users/{user_id}`. The API assigns only `user` and `managed`, and `managed` needs `write:rbac_groups` on top of `write:members`.
- To sign the person out everywhere while keeping them in the organization, send `POST /v1/organizations/users/{user_id}/sign_out`. This endpoint is in beta.
- To end the membership, send `DELETE /v1/organizations/users/{user_id}`.

Members who hold `owner`, `membership_admin` or `primary_owner` cannot be modified or removed through this API. Check the `role` field before attempting a role change or a removal.